On TypeScript SDK workers for Claude Managed Agents (beta) self-hosted sandboxes, the MCP SDK's default request timeout is what finally ends a hung call to a wrapped MCP server if you set no timeout on the MCP client. It fires after about a minute, and the call then becomes an error tool result. This fallback, known as the backstop, belongs to the MCP SDK rather than to the worker.